Input tokens alone understate the size of a conversation, since the reply that just came back will be part of the following request. A Claude Python SDK program counts both:

```python
conversation_tokens = response.usage.input_tokens + response.usage.output_tokens
```

It compares this total with a threshold chosen close to its real input budget. Exceeding the threshold is not enough when summaries are produced concurrently: the program also needs `pending is None`, where `pending` holds any compaction request still in progress. Together, the size check and the pending check decide when background compaction (beta, Claude API) starts.